**The `mcpdo` agent skill**

The `mcpdo` agent skill ships in the `@modelcontextprotocol/inspector` package and teaches a coding agent to drive `mcpdo`, the package's experimental Model Context Protocol (MCP) connection client. The connections that the agent holds then extend its toolset. The skill also teaches it to relay sign-in URLs and to answer parked elicitations, which are mid-call server questions waiting on the daemon. One way to install it is:

```bash
npx skills add modelcontextprotocol/inspector --skill mcpdo
```